Franz-Josef Schrepf, Head of Enterprise Revenue and Partnerships at OpusClip, managed six sales and customer success reps before his team adopted Claude Code, and he saw only a fraction of their work. "I could sit in on maybe two or three calls per week," he said in Anthropic's case study. Preparing for a renewal took hours of manual work per account, such as screenshotting dashboards, downloading contracts, pulling transcripts, and copying notes, and context was scattered across five or six tools.